The operation record is kept with each quote by the quote-build skill in Claude for Manufacturing. Revisions re-derive from it, and it lets someone later check how good the estimates were. Per operation it holds the part, revision priced to, `op_seq`, work center, machine class, rung on the hours ladder, path and cutting data basis. It also stores setup and run (low, expected, high, with units), the quantity breaks they were priced at, every source cited, the geometry estimate's `document_ref` and approval state, and the date derived.